Before wiring up the network call, Aiko wants a realistic mock for her tests. Her publishing company's admin page will show when a given edition of a skill was made and what it does, and so far she has been guessing at field names.

The Get Skill Version endpoint in the Claude API's beta Skills API, `GET /v1/skills/{skill_id}/versions/{version}`, returns a `BetaSkillVersion` object. The example 200 response gives her a fixture to copy:

```json
{
  "id": "id",
  "created_at": "2024-10-30T23:58:27.427722Z",
  "description": "description",
  "name": "name",
  "skill_id": "skill_01JAbcdefghijklmnopqrstuvw",
  "type": "skill_version"
}
```

Six fields appear: `id`, `created_at`, `description`, `name`, `skill_id` and `type`. The `created_at` value is a timestamp, and `type` is `"skill_version"`. Aiko's page can take the date from `created_at` and the explanatory text from `description`.